Enterprise Frontier Safeguards (EFS) has beta status on Amazon Bedrock. The label applies to the Bedrock offering, which customers access and set up through AWS instead of the Claude Console. While the beta lasts, some controls and data retention on Bedrock can differ from the description in Anthropic's EFS guide, and AWS can supply the details.